**My test asserts that a workflow run never has over 1,000 threads. Valid invariant?**

No, that assertion can fail on a run that stayed within its limit. In Claude Managed Agents (beta), a workflow is a program an agent writes to run many agents, and the 1,000 limit counts the agents the workflow starts over the run's whole life. Threads are a separate count. When an agent fails, the server can run it again on a new thread, so one agent may account for more than one thread, and a run might have more than 1,000 threads.

The sign that a run went over the limit is its ending: when the workflow asks for more than 1,000 agents, the run ends with `thread_limit_error`.